Claude Sonnet 5.6 is listed for per-message effort on all but one of the platforms that offer it. Per-message effort is the Messages API beta that changes the effort level for later turns while leaving the top-level value alone. The model's coverage takes in the Claude API, Claude Models on Google Cloud (Anthropic managed and Google managed), Microsoft Foundry (hosted on Anthropic and hosted on Azure), Claude Platform on AWS and Amazon Bedrock (`bedrock-runtime`). It does not appear on the other Amazon Bedrock list, which has three models.